**Q: We use Google sign-in for Vertex AI in Claude Desktop, served from our own bootstrap server. Can I switch `oauth` to the new value while part of the fleet is on older builds?**

No. Claude Desktop v1.40609.0 (2026-08-27) changed the Vertex AI credential kind for Google sign-in to `inferenceCredentialKind: "interactive"`, matching other providers, and kept `oauth` working until October 7, 2026 (12:00 PM Pacific Time). For nested JSON, meaning a self-hosted bootstrap server or a Setup JSON export, the advice was to keep `oauth` until the whole fleet ran that release or later. An older desktop drops the Google client ID from a nested `interactive` credential, and Vertex sign-in stops working. Flat MDM keys, .mobileconfig and .reg files are unaffected.